# Review comments: an upgrade checklist for Claude Code 2.1.268

An administrator drafted these notes for moving a team to Claude Code 2.1.268 (September 10, 2026).

```text
1. Deny rule: WebFetch (also stops artifact reads and updates)
2. TodoWrite is available on every model
3. Gateway rates: developers compare /cost with the spend meter by hand
4. Gateway is on our own public IPv4 block; /login needs to work
5. Plugin script parses the text output of claude plugin install
```

**Line 1 is out of date.** In 2.1.268 plain `WebFetch` deny and ask rules stopped applying to the Artifact tool's reads and updates. Add an `Artifact` rule, or `WebFetch(domain:claude.ai)`.

**Line 2 is wrong.** TodoWrite, TaskCreate, TaskGet, TaskUpdate and TaskList were offered only on Claude 3.x, Opus 4.0–4.7, Sonnet 4.0–4.6 and Haiku 4.5. For other models, set `CLAUDE_CODE_ENABLE_TODO_TOOLS=1`.

**Line 3 has a better answer.** When `gateway.yaml` for the Claude apps gateway had `pricing:` set, managed settings passed the same rates to signed-in clients, and both `/cost` and telemetry matched the spend meter.

**Line 4 should name the setting.** The `gatewayInternalNetworks` managed setting was introduced for this case: it let administrators allow `/login` to a gateway on the organization's own public IPv4 block.

**Line 5 can use structured output.** The `install`, `uninstall`, `update`, `enable` and `disable` subcommands of `claude plugin` all gained `--json`. Rows of `claude plugin list --json` gained `errorDetails` and `noteDetails`, and `claude auth status --json` started including `configDirectory`.